**Filling the silence from my own app**

*Is there anything I can do in my own code about the quiet gap in a streamed Claude API response? One of our products is voice, so there's no screen at all.*

Yes, the application can cover that gap itself. In a visual interface, show a status line that names the tool currently in use. In a voice product, play a short spoken holding phrase when a tool call starts.

Both fill the same silence that the `display` field on the thinking configuration addresses from the API side, such as the empty opening seconds when the model thinks first. They change how the wait feels more than its length, so judge them on the time until the user first gets any output.